**Ask who needs control, then pick the MCP primitive**

For every piece of functionality you plan for a Model Context Protocol (MCP) server, start with one question: who needs to control it? If the aim is to extend what Claude can do, the answer is the model, and you build a tool. Where your app's UI needs data, control belongs to the application, which points to a resource. Predefined workflows for users call for a prompt. Treat this mapping as high-level guidance, and weigh it against the particular use case.